# Onboarding memo: the capability rule is a first filter for advisor choices

Welcome to the agents team. Our services call the Claude Messages API with the advisor tool, a beta feature of type `advisor_20260301`. The model in the request's top-level `model` field is the executor, and the model named inside the tool definition is the advisor that it consults for guidance.

The general rule has two parts. An advisor must be at least as capable as the executor, and also at least as capable as Claude Sonnet 4.6, no matter which executor is running. Use the rule to shortlist, then confirm against the executor's own list of supported advisors. That list decides the outcome, and a pair outside it returns a `400 invalid_request_error` naming the two models.

Family names are a poor guide to capability here. Please don't assume that an Opus model can always advise a Sonnet model:

- `claude-opus-4-8` and `claude-opus-4-7` are not accepted by Claude Sonnet 5.6 or Claude Sonnet 5.5 executors.
- `claude-opus-4-6` is refused by those two and by Claude Sonnet 5 as well.
- `claude-sonnet-5-6` and `claude-sonnet-5-5` are valid advisors for Claude Opus 4.8, Opus 4.7 and Opus 4.6 executors.

The lists near the floor hold another surprise. A Claude Opus 4.6 executor can be advised by `claude-haiku-5-5` or `claude-sonnet-5`, because it takes everything that Sonnet 5 and Haiku 5.5 executors take, with `claude-opus-4-6` added. So this is a supported pair:

```json
{
  "model": "claude-opus-4-6",
  "tools": [
    {"type": "advisor_20260301", "name": "advisor", "model": "claude-haiku-5-5"}
  ]
}
```

One step further down, a Claude Sonnet 4.6 executor accepts all of the Opus 4.6 list and `claude-sonnet-4-6` too. An Opus 4.6 executor does not accept Sonnet 4.6 in return.